Marta is embedding meetings in a language school's website and has two problems. The browser console on one page complains about a shared memory buffer, and on another page the meeting area stays empty.

Both appear among the web-specific issues in the Zoom Meeting SDK troubleshooting guide, which belongs to the partner-built Zoom plugin in Anthropic's `knowledge-work-plugins` repository. For a `SharedArrayBuffer` error, the guide gives missing headers as the possible cause and says to add COOP/COEP headers. For a component that does not render, the possible cause is a wrong container, meaning the page element that is supposed to hold the Zoom interface. The thing to check there is the `zoomAppRoot` element.

The two faults therefore have separate fixes. Marta adds the COOP and COEP headers for the first page, and on the second she confirms that `zoomAppRoot` is the element she intended.